Jonas, an admin at a media company, wants a web page Claude opened to post to the team's storage bucket without Claude's Google credential. He has already removed `storage.googleapis.com` from **Allowed hosts** on every connection and connector in the channel that covered it.

The next step in Claude Tag is adding the host as an allowed domain. A new entry is **Read-only**, so Jonas opens **Advanced** before clicking **Add**. Under **Methods** he selects **Custom** and chooses `POST` plus the other methods Claude needs. Because this is a shared host, he fills in **Path patterns (optional)** with the start of each needed path:

```
^/example-bucket/
```

The entry's limits apply even when the channel's environment allows the host. On a shared host whose paths don't name the organization's own bucket or project, path patterns can't stop Claude from sending data to other Google customers' projects.